**Briefing: credentials, verification and logs in Zoom Team Chat integrations**

This briefing summarizes part of the security guidance in the team-chat skill of the Zoom plugin, a partner-built Claude plugin kept in the anthropics/knowledge-work-plugins repository on GitHub. The guidance is in the file `partner-built/zoom-plugin/skills/team-chat/concepts/security.md`.

**OAuth credentials.** OAuth is the authorization framework through which an app obtains tokens to act with granted permissions. The guidance gives three recommendations for it:

- Refresh tokens, which an app uses to obtain new access tokens, should be stored securely. The guidance specifies encrypting them at rest, meaning while they sit in storage.
- Client secrets, the confidential credentials that identify an app, should be rotated if they leak. Rotation means replacing the secret with a new one, and a leak is the condition that the guidance names for doing so.
- Scopes, the permissions that an app requests, should follow least privilege, so the app asks only for what it needs.

**Logging.** The guidance recommends recording request IDs and correlation IDs, which are identifiers used to trace a request or a set of related operations. It attaches a warning to this advice: avoid logging tokens or PII (personally identifiable information). Tokens therefore come up twice in the guidance, once in the advice to encrypt stored refresh tokens and once in the advice to keep tokens out of logs.

**Inbound requests.** For webhooks, the HTTP requests that arrive at the integration's endpoint, the guidance advises verification using Zoom's verification mechanism for Team Chat subscriptions.